A broken measurement is the right label for zero dropped blocks on any test slice that does not replay thinking on most turns. In Claude API preserved-thinking testing, on models such as Claude Fable 5.1, a slice is a set of captured conversations, and a block is dropped when the history before it was edited. Zero is the wanted result only when most turns replay thinking. If production traffic really carries little thinking, report that as a finding about exposure to the check, not as a pass.